**Glossary: six names in the Anthropic C# SDK for the Claude API**

**`anthropic-ratelimit-*`.** This is the naming pattern of the rate limit headers on a Claude API response. One member of the family is `anthropic-ratelimit-requests-remaining`. C# code reads them from a raw response.

**`MessageParam`.** This is the element type of the conversation list. A single `List<MessageParam>` accepts `UserMessageParam`, `AssistantMessageParam` and `SystemMessageParam` objects. When a follow-up turn brings a new instruction, the assistant's earlier reply is appended first, and these two entries come after it:

```csharp
messages.Add(new UserMessageParam { Content = "Now review the calling code." });
messages.Add(new SystemMessageParam { Content = "From now on, include type annotations." });
```

**`RequestID`.** On a raw response, `response.RequestID` contains the request id.

**`SystemMessageParam`.** An entry of this type in `Messages` delivers a system instruction in the middle of a conversation. It belongs immediately after a user message, either last or with an assistant turn next. The request's top-level `System` value stays what it was. On the beta path, the counterpart is `BetaSystemMessageParam`.

**`WithOptions`.** This client method returns a copy with adjusted options and leaves the original as it is. It suits reaching a second workspace from a client that already exists:

```csharp
var otherWorkspace = client.WithOptions(options => options with
{
    ExtraHeaders = new Dictionary<string, string> { ["anthropic-workspace-id"] = "wrkspc_other" },
});
```

The request then goes out through `otherWorkspace.Messages.Create(...)`.

**`WithRawResponse`.** Written between the client and `Messages`, as in `client.WithRawResponse.Messages.Create(...)`, it makes the call return the HTTP response. That object is where the response headers and the request id can be read.